Moving an agent workload between the Claude API and a cloud-based offering raises the question of whether rubric-graded sessions come along. They do on two platforms: Claude Platform on AWS and Claude Models on Google Cloud (Anthropic managed). The maturity label is identical in all three places, which is beta. The feature providing these sessions, in which a grader evaluates the agent's artifact after each iteration, is Claude Managed Agents outcomes.